**Matching Claude's published search scores without special access**

Developers who want to check Claude's reported DeepSearchQA or BrowseComp numbers can do so through the public Messages API. They need an agent loop that calls web tools from code (programmatic tool calling), lets the server summarize history as it grows (server-side compaction, in beta), and gives the task a token total (task budgets, in beta). To move that loop to BrowseComp or to an in-house deep-research test, three things change: the dataset, a few config lines, and the grader. A worked Python version appeared on June 25, 2026 as the Claude Cookbook notebook "Reproduce Claude's agentic search benchmark scores in the Messages API."